Starting an outcome-driven session in Claude Managed Agents takes only one request. Rather than making an empty session and following up with a separate send, the developer includes the outcome definition in the create call, and the agent loop starts from there. The definition is a single `user.define_outcome` event with a `rubric`, placed in the session's `initial_events` array.